The managing partner of a mid-sized firm keeps hearing the same complaint from associates: research, first drafts and document review take up most of the week. She wants to know whether an AI tool made for lawyers exists among the products that Anthropic's partners list, since general chat tools do not seem shaped around legal work.

Harvey is one such product. It is a legal AI platform powered by Claude, Anthropic's AI, and it has a listing on the Claude Marketplace. The listing's pitch covers the three tasks her associates named: "Research, draft, and review legal work faster, with agents built for lawyers." That wording is the provider's own description of the product. To take it further, she can use the "Request to buy" option on the Harvey listing.